Flaky test suites are the business of a small repair studio that runs Claude Code for paying client companies. The founder has always signed in with her claude.ai account, and she now wants each client's requests marked as that client's.

The marking comes from a user profile, a per-customer record whose `uprof_` ID lets Anthropic separate one end customer's traffic from the rest. Claude Code and the Claude Agent SDK send that ID in a custom `anthropic-user-profile-id` header. The sign-in method has to change along with it. When either tool sends a user profile ID, authenticate with a credential from the organization that created the user profile, not a claude.ai login.

Since the custom header covers the whole process, the studio also starts one process per client. On Amazon Bedrock this setup doesn't apply; contact the account team there.